Finding a customer on Anthropic's eligibility list does not mean Enterprise Frontier Safeguards (EFS) is approved for them. The platform still has to create something for Anthropic to approve, mark it as eligible, and save its ID alongside the customer record. Each customer normally has exactly one, while two are used when the customer in turn serves Claude to customers of their own. That object is the customer's user profile.